# Questions from a new teammate about installing skill-creator for Claude Code

**We test our skills by running prompts with and without them. Is there a tool for that?**

Claude Code has two that automate this baseline comparison. `claude plugin eval` is for a skill that ships in a plugin. The skill-creator plugin is for iterating on a single skill inside a Claude Code conversation.

**Can I write test cases once and use them with both?**

No. The skill-creator plugin keeps its cases in its own `evals/evals.json` format, and that format isn't interchangeable with the one `claude plugin eval` uses.

**I want skill-creator. Do I type the install command in my shell?**

It goes at the Claude Code prompt. Start Claude Code in the terminal with `claude`, and once it is running, enter:

```text
/plugin install skill-creator@claude-plugins-official
```

**What if I work in the VS Code extension or the desktop app?**

Install the plugin from the official marketplace there.

**My install failed. Which fix applies?**

Read the message closely, because the two common failures call for different commands. When Claude Code reports `Marketplace "claude-plugins-official" not found`, the marketplace has to be added:

```text
/plugin marketplace add anthropics/claude-plugins-official
```

When it reports `Plugin "<name>" not found in marketplace "claude-plugins-official"`, the catalog copy on your machine may be stale, so update it:

```text
/plugin marketplace update claude-plugins-official
```

**Does either command install the plugin?**

Neither replaces the install. After adding or updating the marketplace, retry `/plugin install skill-creator@claude-plugins-official`.